A connection or disconnection for Claude in Slack can affect a single Slack workspace or all the workspaces of a Slack Enterprise Grid organization. The Claude Compliance API activity feed (`GET /v1/compliance/activities`) labels the narrow case `workspace` and the wide case `enterprise_grid`. Both values are found in the optional, nullable `scope` field, which describes the reach of the claim on `slack_workspace_claimed` (a connection) and the reach of the revocation on `slack_workspace_claim_revoked` (a disconnection).